**Video events in the Zoom Video SDK for Web**

Four video events appear in the Zoom plugin's API reference for the Zoom Video SDK for Web. `peer-video-state-change` reports a peer's video turning on or off. `video-active-change` reports that a video stream changed, `video-capturing-change` that the capture state changed, and `video-dimension-change` that the video's dimensions changed. Their payloads are as follows.

```
peer-video-state-change  {action: 'Start'|'Stop', userId}
video-active-change      {state: VideoActiveState, userId}
video-capturing-change   {state: VideoCapturingState}
video-dimension-change   {width, height, type}
```